At an insurance company whose network runs a TLS-inspection proxy, an analyst can reach the LLM gateway with curl without trouble. Claude Code, on the same machine, stops with `SSL certificate verification failed`. A colleague sees `Self-signed certificate detected` instead.

Both errors mean Claude Code's runtime isn't trusting the same certificate authority (CA) that `curl` uses. This mismatch is common behind corporate TLS-inspection proxies, and it explains why the curl test succeeds while Claude Code fails.

The analyst sets `NODE_EXTRA_CA_CERTS` to the path of the CA bundle and starts `claude` from that shell, replacing the example path with the real one:

```bash
export NODE_EXTRA_CA_CERTS=/path/to/ca-bundle
```